A developer studying multi-agent designs opens one of the question files from a run and finds pages of an earlier lemma pasted in, yet no statement of the problem itself. Both features follow from how `/math-proof:siege`, in the math-proof plugin, briefs its judge sub-agent. The worker that answers a query sees only that query file followed by the complete problem statement. It gets no summary, no ledger, no other results and nothing from other rounds. Every query must therefore be self-contained, so the judge includes inline any prior result or partial argument the query builds on. Long passages are spliced in from the answer file with the shell rather than retyped. The brief also tells the judge not to copy the problem statement into any query; the worker already receives it after the query file.